# Decision guide: does the Claude Cowork EDR integration fit your organization?

**Do you want your security console to show what Cowork does locally?** On a user's computer, Claude Cowork runs shell commands and code in an isolated virtual machine (VM), and the endpoint detection and response (EDR) sensor already on that computer can't see into it. The integration places your sensor inside the VM so that its activity reaches your existing console.

**Where do the sessions run?** Only the local VM is covered. Some Cowork tasks run in a cloud VM hosted on Anthropic's servers, and no EDR sensor can be installed there.

**Which plan and platform do you have?** You need a Team or Enterprise plan, where the feature is in beta. It supports Claude Desktop for macOS and Windows, as well as Claude Desktop connected to Microsoft Foundry, Amazon Bedrock, or Google Cloud Vertex AI.

**Is your vendor approved?** Claude Desktop installs a sensor package only when it is signed with an approved vendor's key. The approved vendors are AIR, CrowdStrike, Evoke Security, Kontext, Neo, Netzilo, Palo Alto Networks, Pluto Security, SentinelOne, Tanium, Upwind, and Zscaler.

**What if it isn't?** Ask the vendor to apply through Anthropic's form for EDR vendors. If you have an Anthropic account team, tell them that you need it.

**What will it cost?** During the beta, Anthropic adds no extra charge for the integration. The vendor may charge for the sensor, so get pricing details from the vendor.